**Postmortem: A Shared Header Broke Every Store Request**

*Summary.* After a refactor, all of our requests to memory stores in Claude Managed Agents (public beta) returned 400, while session creation kept working.

*Background.* A memory store is a workspace-scoped set of small text documents that persists from one session to the next. Our Python service creates stores with `client.beta.memory_stores.create(...)`, and a TypeScript admin tool does the same with `client.beta.memoryStores.create({...})`. Sessions then pick a store up by listing it in `resources[]`.

*Cause.* The refactor moved both codebases onto a helper that added the `managed-agents-2026-04-01` beta header to every Managed Agents request. The SDK already sets `agent-memory-2026-07-22` automatically on memory store calls, so those requests went out with both headers. The API answers that combination on a memory store request with a 400.

*Why sessions survived.* Attaching a store is part of a session call, and session calls use `managed-agents-2026-04-01`. The helper happened to send the right header there.

*Fix.* We stopped adding `managed-agents-2026-04-01` to memory store calls and left their header to the SDK.

*A second finding.* One engineer tried to reproduce the failure on a laptop and found that `client.beta.memory_stores` did not exist in the installed Python SDK. The remedy for a missing namespace is upgrading to the latest SDK release, which resolved it.

*Follow-ups.*
- Remove the blanket header from the planned Go worker before it ships; it creates stores through `client.Beta.MemoryStores.New(ctx, ...)`.
- Add a test that creates a store and then a session that attaches it, since the two steps depend on different beta headers.